Mixed audio and per-user audio are the two audio capture modes of the Zoom Video SDK for Windows, according to the Raw Audio Capture example in the Zoom plugin from Anthropic's knowledge-work-plugins repository. In mixed audio mode, all participants are combined into a single stream. In per-user audio mode, each participant in the session has a separate stream.